A Discord bot token can reach the Claude Code Discord channel plugin by either of two routes. The channel, in research preview, is the MCP server that relays Discord messages to an open session. On the shell route, define `DISCORD_BOT_TOKEN` in your environment first and start Claude Code afterward. On the file route, the token is kept in `~/.claude/channels/discord/.env`, and Claude Code saves it there when you run `/discord:configure <token>`.